Step 4a of the `tres-erp-rule-suggestions` skill, in the TRES Finance plugin for Claude Code, confirms the inventory strategy that Step 2 derived from the organization's cost basis mode. In `by_asset` mode, where inventory is tracked per asset across the whole organization, Claude walks through the asset classes, groups similar assets and asks which inventory account each maps to. In `by_wallet` mode, where inventory is tracked per wallet, Claude walks through the wallets, groups them by purpose and asks the same question for each.